trade-study-report, a Claude for Manufacturing skill, surfaces manifest-level signals before it scores options taken from a design-space-explore variant manifest. A non-empty `requested_not_driving` means part of the requested design space was never explored, and the skill says so. The value `variant_count_confirmed: false` means the variant set was never confirmed with the engineer before generation, and the skill notes that in the report.